**Q: Getting 400s from some Claude calls on Amazon Bedrock since I started adding customer profile IDs everywhere. Why only some?**

Not every Bedrock model and endpoint accepts a user profile ID, the `uprof_` value that attributes a request to one of your end customers. Those that don't accept it can return a 400, so send it only to the ones that do. Check the placement as well: Bedrock expects a top-level `user_profile_id` field in the request body, whereas the Claude API uses the `anthropic-user-profile-id` header. Bedrock has no `/v1/user_profiles` endpoints, so create profiles in a Claude API or Claude Platform on AWS organization and link your AWS account to it before sending an ID. A successful Bedrock response doesn't confirm that the ID matches a profile. Supported models and endpoints are listed at `https://platform.claude.com/docs/en/manage-claude/user-profiles/platforms.md`.